`gcloud auth application-default login` authenticates you with GCP (Google Cloud Platform), and you run it before accessing Claude models on Vertex AI.

```
gcloud auth application-default login
```

This is the command given by a reference answer in the evaluation set of the Claude Cookbook guide "Retrieval augmented generation", published July 2, 2024. A generated answer that was graded correct added that the command authenticates your local environment.